A general counsel looking at a dozen shortfalls against a new AI regulation wants to know what kind of work each one will take. Some might be fixed by editing a document, while others could mean going back to a supplier or changing software.

The reg-gap-analysis skill, part of the AI Governance plugin in Anthropic's claude-for-legal repository, answers this with a field that Claude fills in for every requirement it compares against current practice:

```markdown
**Effort to close:** [Policy update only | Process change | Product/system change |
New assessment required | Vendor renegotiation | Registration / filing]
```

A gap therefore falls into one of six kinds of work: a policy update only, a process change, a product or system change, a new assessment, a vendor renegotiation, or a registration or filing. Effort matters again when the skill prioritizes gaps, since it weighs effort against impact.